**Keeping one memory-hungry Claude Code session from ending its neighbors**

If several Claude Code sessions sit under one memory limit and hit it, the kernel picks processes to kill without regard to which session owns them, so one session's usage can end the rest. The killing is confined to the container or unit whose limit was reached, which makes separation possible in a self-hosted environment (public beta, Team and Enterprise plans). Give every runner, the process that executes sessions in your network, its own limit equal to one session's memory, and run it at `--capacity 1`.